A developer building a language-tutoring app wrote her Anthropic settings file by hand. Comparing it with a colleague's, she notices that his begins with a line hers lacks, and she worries that her file is invalid:

```json
"version": "1.0"
```

That line belongs to an Anthropic profile, the named configuration that the Anthropic SDK and the `ant` CLI read. Both of a profile's files, the config at `<config_dir>/configs/<profile>.json` and the credentials at `<config_dir>/credentials/<profile>.json`, carry a top-level `version` field. Its value is a string in `major.minor` format, so it is written in quotes, as in `"1.0"`. The SDK writes the field automatically.

The missing line does not break her config. When a hand-authored config omits `version`, the SDK treats the file as the current version. She can leave it out or add it at the top level.